**Q: Solo practitioner here. I take it the employment-legal setup won't make me invent an approval chain?**

Correct. For a solo or small-firm user with no hierarchy, the cold-start-interview skill of the employment-legal plugin (Anthropic's claude-for-legal repository) tells Claude to skip or reframe the escalation-chain questions. Where another user would hear "who approves above your threshold," you are asked "when do you call in outside counsel or a colleague for a second opinion."

In your practice profile, escalation then maps to "consult" and not to "route for approval." The escalation table produced at the end of the interview should show no internal tiers above you. It lists outside counsel, an insurer, or "no further escalation" in their place.